# Implementation Brief: A Tide Lookup Tool for Claude in Go

This brief specifies `get_tide`, a tool that Claude can ask a sailing app to run. The app uses the Anthropic Go SDK.

**Input.** Declare the arguments as a tagged struct and reflect it with `github.com/invopop/jsonschema`. The reflected `Properties` and `Required` values fill an `anthropic.ToolInputSchemaParam`.

```go
type GetTideInput struct {
	Harbor string `json:"harbor" jsonschema_description:"The harbor to look up."`
}

reflector := jsonschema.Reflector{
	AllowAdditionalProperties: false,
	DoNotReference:            true,
}
var v GetTideInput
schema := reflector.Reflect(v)
```

**Registration.** Describe the tool as an `anthropic.ToolParam`, then wrap it, because `Tools` in `anthropic.MessageNewParams` holds `anthropic.ToolUnionParam` values.

```go
toolParams := []anthropic.ToolParam{
	{
		Name:        "get_tide",
		Description: anthropic.String("Accepts a harbor name, then returns the next high tide."),
		InputSchema: anthropic.ToolInputSchemaParam{
			Properties: schema.Properties,
			Required:   schema.Required,
		},
	},
}
tools := make([]anthropic.ToolUnionParam, len(toolParams))
for i, toolParam := range toolParams {
	tools[i] = anthropic.ToolUnionParam{OfTool: &toolParam}
}
```

**Display.** A `message` returned by `client.Messages.New` can contain text and tool calls together. Print both kinds:

```go
for _, block := range message.Content {
	switch block := block.AsAny().(type) {
	case anthropic.TextBlock:
		println(block.Text)
	case anthropic.ToolUseBlock:
		inputJSON, _ := json.Marshal(block.Input)
		println(block.Name + ": " + string(inputJSON))
	}
}
```

**Execution.** The app runs the lookup itself. In a second pass using `switch variant := block.AsAny().(type)`, switch on `block.Name`, match `case "get_tide"`, and decode the arguments with `json.Unmarshal([]byte(variant.JSON.Input.Raw()), &input)`, where `input` is a `GetTideInput`.

**Control flow.** Wrap the request, display and execution steps in a `for` loop with no condition. Each round calls `client.Messages.New` with the grown message history and the unchanged `tools`. Gather each round's outputs in `toolResults`, and leave with `if len(toolResults) == 0 { break }`, which triggers when a response requests no tool.